`transparency_log_leaf_index` and `workspace_uuid` both matter when checking an Access Transparency `anthropic_access` event against the transparency log (beta), an organization's append-only, signed record of these events. The first is an integer giving the event's zero-based position in the log. It is present whenever the event has a leaf, meaning an entry in the log, and absent otherwise. The second is not among the log's leaf fields, so an inclusion proof does not cover its value.